Unique fonts, cohesive colors and themes, and animations are what a developer can request from Claude Sonnet 5 in place of cookie-cutter "AI slop" design. The same short system-prompt passage can ban Inter, Roboto, Arial, and system fonts, cliched color schemes (particularly purple gradients on white or dark backgrounds), and predictable layouts. That passage is the `<frontend_aesthetics>` directive. It pairs well with a concrete design spec or with having the model propose options before building. For a fuller treatment, the anthropics/claude-code repository on GitHub holds the frontend-design skill.